Picking the best of several candidates returned by one call is a pattern that does not carry over to Claude through the OpenAI SDK. Anthropic's compatibility layer for the Claude API hands back a single completion each time, and a request that sets `n` to anything other than 1 fails with a 400 error. Selection logic that ranks entries would have only one entry to rank, since the response's `choices[]` array never holds more or fewer than one item.